**Q: How does a Zoom App turn the camera overlay on and off?**

It uses two calls from the Zoom Apps SDK Layers API. Camera mode, which overlays content on the user's own camera feed, starts when the app runs a rendering context with the `camera` view, and it ends when the app closes that context:

```javascript
// Start camera mode
await zoomSdk.runRenderingContext({ view: 'camera' });

// Exit camera mode
await zoomSdk.closeRenderingContext();
```

The camera mode guide in the Zoom plugin from Anthropic's knowledge-work-plugins repository lists both `runRenderingContext` and `closeRenderingContext` among the capabilities passed to `zoomSdk.config()`. It also warns that camera mode takes time to initialize after it starts, and that drawing too early fails silently.